**Letting support staff look without touching**

Nadia leads customer support at a software vendor. Her agents want Claude to check issue and pull request status, and she currently asks them to begin each chat with "don't change anything."

Configuration does this better. In Claude Desktop on third-party inference, the local GitHub connector's `managedMcpServers` entry can set `readOnly` to `true`, which starts the bundled github-mcp-server with read tools only. Write tools are not registered at all.

```json
{
  "name": "GitHub",
  "server": "github",
  "clientId": "OAUTH_APP_CLIENT_ID",
  "toolsets": "context,repos,issues,pull_requests",
  "readOnly": true
}
```

The `toolsets` field takes a comma-separated list of github-mcp-server toolsets, or tool groups, to enable. Left out, it falls back to the bundled server's default toolsets. For finer control, her administrator can add `toolPolicy`, which sets per-tool approval locks as it does for any managed server.